**How does Anthropic tell my end customers apart if all the Amazon Bedrock traffic comes from my single AWS account?**

On an Enterprise Frontier Safeguards (EFS) platform, two paired objects do that job. Inside your AWS account, every end customer who uses EFS gets a Bedrock project of their own, which keeps them isolated from the rest. In your Anthropic organization, you link that project to a user profile, and the profile is what identifies the end customer to Anthropic. Suppose you serve customers A and B: each has one profile linked to one project. When an issue comes up with A, Anthropic can isolate it from B.